Code that parses a retrieved plugin marketplace can work from the field names in the sample success body. They are `id`, `name`, `type`, `created_at`, `source`, `default_installation_preference`, `owner` (an object with its own `type` field), and three sync-related fields: `sync_status`, `last_sync_ended_at` and `last_sync_read_sha`. These appear in the example 200 response of Get Plugin Marketplace, the Claude API's Plugins API endpoint for Claude Enterprise organizations, which returns a `PluginMarketplace` object.